**Q: A user's Claude Console sign-in in Claude Desktop gets refused, and I can't tell why. Where should I look?**

Start with the logs directory on that user's device. Search `main.log`, plus any numbered copies beside it such as `main1.log`, for `forceLoginOrgUUID`, the key that lists allowed organization IDs.

If a warning names the ID of a Claude Console organization that you allow, add that ID to `forceLoginOrgUUID`. For any other warning about Claude Console sign-in, have the user sign out and sign in again with an organization that the key lists. Warn them first: unless `deploymentOrganizationUuid` is set, earlier data can stop appearing in the app after a sign-in to another organization, although the earlier sessions aren't deleted.